**Why a skill shows a leftover `$2` or an empty gap**

Invoking a Claude Code skill with fewer arguments than its `SKILL.md` body refers to produces one of two results. Literal text such as `$2` surviving in the content means an indexed placeholder had no corresponding argument, and Claude Code left it as written. Nothing at all where a value was expected points to a named placeholder, such as `$branch` from `arguments: [issue, branch]` in the frontmatter, which turns into an empty string when no argument matches it.